"Your own server certificate" is a case with its own way of printing the certificate authority (CA) fingerprint for a Claude Enterprise MCP tunnel. It applies on any deployment type and takes the place of the Helm and Docker Compose commands. On release 3.0.0 or later, change to the directory that holds `ca.crt`, the certificate of the CA that signed the install's deployed `tls.crt`, and run:

```bash
openssl x509 -in ca.crt -noout -fingerprint -sha256 | cut -d= -f2 | tr -d : | tr A-F a-f
```